`Launch Claude Tag` is the button that finishes Step 4 of setup for Claude Tag, which is Claude working in a team's Slack channels on a Team or Enterprise plan. When the step lists public channels, the button stays unavailable until you select at least one. Claude Tag joins the public channels you select at launch.